**A test run that Claude Code kicked off ate nearly all the RAM on my Linux box. Can I put a ceiling on that?**

On Linux and WSL, `CLAUDE_CODE_TOOL_MEMORY_LIMIT` caps the memory available to Bash and PowerShell tool commands. It needs Claude Code v2.1.233 or later, and from v2.1.246 it covers Monitor tool commands too.

```bash
export CLAUDE_CODE_TOOL_MEMORY_LIMIT=4G
claude
```

Write the size in plain digits. A bare number means bytes, or you can add a `K`, `M`, `G`, or `T` suffix. The values `0` and `off` switch the cap off. Watch the timing: after the first process that Claude Code starts has turned the cap on or off, editing the value has no effect until you launch `claude` again.